N+1 database queries arise when code makes database calls inside loops. Anthropic's article "Optimize code performance quickly" (October 6, 2025) says that eliminating them can reduce response times from seconds to milliseconds, often a 10-100x improvement. The article attaches a condition to such figures: how much performance improves depends on the starting point.